**The Workforce Management reference in the Zoom plugin**

Anthropic's knowledge-work-plugins GitHub repository holds, under `partner-built/zoom-plugin`, a Claude plugin for planning, building and debugging Zoom integrations. Its rest-api skill includes a reference file named `workforce-management.md`, which is an endpoint inventory: a list of the HTTP methods and paths offered by the Zoom Workforce Management API. The methods and paths are generated from the `paths` object of the official Zoom API Hub OpenAPI document, published at https://developers.zoom.us/api-hub/workforce-management/methods/endpoints.json.

Requests go to the base URL `https://api.zoom.us/v2`, and each listed path begins with `/workforce-management/`. By the reference's count, the API has 12 endpoint operations spread over 9 path templates. An operation is one method on one path, so a single path template can carry several operations. The operations are sorted under 5 tags:

| Tag | Operations |
|---|---|
| Forecasts | 2 |
| Imports | 2 |
| Organizational Groups | 5 |
| Reports | 2 |
| Schedules | 1 |

Two notes in the file govern how it should be used. The first concerns scopes, the named permissions attached to API operations. The reference states that scope names are defined per operation and frequently use granular names, and it directs developers to check the Zoom API Hub operation page for the exact scopes before implementation. The second note divides labor within the rest-api skill. The reference file is meant for endpoint discovery and inventory, while the skill's `examples/` folder supplies orchestration patterns and is not the canonical source of path names.